**When a session started on claude.ai uses auto mode**

Leaving the mode unselected on claude.ai can result in auto mode, provided that auto mode is the default on the computer where the session runs. Claude Code introduced this behavior on January 6, 2027, in version 2.1.361. It concerns sessions that begin on claude.ai and run on the user's own machine through `claude remote-control`.